Claude Haiku 4.5 sessions with long histories need attention before self-hosted Claude Managed Agents is rolled back from 0.20.0 to release 0.16.x or earlier. On those older releases, a Claude Haiku 4.5 session that holds more than 200,000 tokens of history ends permanently at its next turn. Finish any task that you need from these sessions while 0.20.0 is still running.